**Poll first or respond first?**

*I know the pieces involved in waking a self-hosted Claude Managed Agents worker by webhook, but not their sequence. Do I grab the work and then reply, or the other way round?*

The reply must not wait on the work. With a webhook registered for `session.status_run_started`, the sequence is:

1. Verify the delivery with `client.beta.webhooks.unwrap()`.
2. Acknowledge it by returning from the HTTP handler.
3. In a background task, drain the work queue with the poller (`client.beta.environments.work.poller(...)` in Python and TypeScript), which claims items until none are left.
4. Pass each claimed item to `handle_item()` (`handleItem()` in TypeScript), which services it.

Steps 3 and 4 stay out of the request path because a session run outlasts the webhook delivery timeout. Keep the process alive until the drain ends.